**`ClaudeAgentOptions` with a custom tool server (Python Claude Agent SDK)**

`ClaudeAgentOptions` carries the settings that connect a custom tool server to a query. Its `mcp_servers` dict registers the in-process MCP server under a key, and its `allowed_tools` list pre-approves tools by name. The options object goes to `query`, whose messages are read with `async for`.

```python
from claude_agent_sdk import query, ClaudeAgentOptions

async def main():
    # converter_server comes from create_sdk_mcp_server
    options = ClaudeAgentOptions(
        mcp_servers={"converter": converter_server},
        allowed_tools=["mcp__converter__convert_units"],
    )
    prompt = "Convert 100 kilometers to miles."
    async for message in query(prompt=prompt, options=options):
        print(message)
```